Not every Claude Console organization can manage spend limits from code. Those included in an early-access preview may use their admin credential to set, read, list and delete limits, at the organization level and for workspaces. For a Claude Enterprise organization the credential is different: a key that the primary owner creates in claude.ai with matching scopes, and not an `sk-ant-admin` key. In current Anthropic SDK releases, the accessor is `client.beta.organization.spend_limits`.